Pendo's in-house package of skills is a collection that the product analytics company distributes to its employees as part of its internal use of Claude. Zain Lakhani, Pendo's Chief AI Officer, said it includes finance skills and Excel skills. The contents have two origins: some skills come from the public library, and others are custom. He mentioned the package in a Q&A with Anthropic while explaining that Claude Code use at Pendo goes well beyond engineering.